**We wrap every chunk from our product wiki as a pretend document so that Claude will cite it. My lead calls this the only way. True?**

It stopped being necessary on July 3, 2025. Anthropic's release note for that day launched search result content blocks in beta, a way for tools to hand Claude search results with proper source attribution. The note made two claims that bear on your setup: the resulting citations matched the citation quality of web search, and custom knowledge base applications no longer needed document workarounds to get citations. A wiki retriever like yours fits that description. Search result content blocks left beta on the Claude API and Vertex AI on August 8, 2025.